**Amazon Bedrock Messages API: eleven models for on-demand compaction**

Amazon Bedrock's Messages API lists on-demand compaction (beta `compact-2026-09-04`), the feature that has Claude return a summary when the application sends the `compaction` parameter, for eleven models:

- **Haiku:** Claude Haiku 5.5
- **Sonnet:** Claude Sonnet 5 and 5.5
- **Opus:** Claude Opus 4.7, 4.8, 5 and 5.5
- **Fable:** Claude Fable 5 and 5.1
- **Mythos:** Claude Mythos 5 and 5.1

The status is beta for all of them. Amazon Bedrock (bedrock-runtime) has a separate, different list.